**Questions and answers: content and other tools in the WordPress plugin for Claude**

*What is this plugin?*
It is the Claude marketplace entry titled WordPress, with the tagline "Build & publish with WordPress". Users build and manage WordPress sites with it through a conversation.

*Which tools handle content items?*
Five are listed: `wpcom-content-items-create`, `wpcom-content-items-get`, `wpcom-content-items-list`, `wpcom-content-items-update` and `wpcom-content-items-delete`.

*Do content terms have a matching set?*
They do. The names are `wpcom-content-terms-create`, `wpcom-content-terms-get`, `wpcom-content-terms-list`, `wpcom-content-terms-update` and `wpcom-content-terms-delete`.

*How are content types covered?*
The listing shows two tools for types, `wpcom-content-types-get` and `wpcom-content-types-list`. Unlike items and terms, types are not listed with create, update or delete tools.

*Which listed tools concern neither content nor domains?*
Apart from its content and domain tools, the plugin lists `docs`, `wpcom-blocks-allowed`, `wpcom-change-account-currency` and `wpcom-checkout-url`.

*Some tool names end in delete or update. Does the agent make changes without asking?*
That depends on the user's choice. According to the listing, the user chooses what the agent can do on each site, and also whether it asks before every change or proceeds on its own.